**Q: Our scan reports the same bug over and over. How do I collapse the repeats?**

Deduplicate by root cause. Anthropic's guide "Using LLMs to secure source code" notes that scanners often flag one bug at multiple call sites or report multiple symptoms of a single cause. It describes one practical approach in two passes:

1. Run a cheap deterministic pass that matches findings in the same file and same category, with vulnerability line numbers within ten lines of each other.
2. Have a model apply qualitative rules to what remains.

If your harness generates proofs of concept (PoCs) and patches for each finding, another approach is to check whether the patch for one finding also disarms the PoCs of others.